When a cluster of dots on a single-cell map stands out and a researcher wants Claude's view on just those cells, drawing an outline around them marks the group for a question. In Claude Science, with the chat open on a computer, the drawing begins after clicking **Select** in the map, and once the cells are enclosed, the button that takes the question to Claude is **Ask Claude**.